**plugin-dev use case: creating a validation plugin**

"Creating a Validation Plugin" is a use case in the README of the plugin-dev plugin for Claude Code. It begins with the request "Create hooks that validate all file writes for security", answered by the hook-development skill and its examples. The hooks are then tested before deploying with `validate-hook-schema.sh` and `test-hook.sh`. Last, the plugin-structure skill shows best practices for organizing the hooks and configuration files.

```bash
./validate-hook-schema.sh hooks/hooks.json
./test-hook.sh my-hook.sh test-input.json
```